`client.Beta.Organization.ExternalStorage` is the beta service in the Anthropic Go SDK for an organization's external storage. It has six methods: `New`, `List`, `Get`, `Update`, `Delete` and `Activate`. `New` sends POST /v1/organizations/external_storage, takes `anthropic.BetaOrganizationExternalStorageNewParams` and returns `*anthropic.BetaExternalStorage`. `List` sends GET to the same path and returns `*pagination.PageCursor[anthropic.BetaExternalStorage]`.

```go
client.Beta.Organization.ExternalStorage.New(ctx context.Context, params anthropic.BetaOrganizationExternalStorageNewParams) (*anthropic.BetaExternalStorage, error)
client.Beta.Organization.ExternalStorage.List(ctx context.Context, params anthropic.BetaOrganizationExternalStorageListParams) (*pagination.PageCursor[anthropic.BetaExternalStorage], error)
```